**Worked example: planning a browser-based directory of MCP servers**

A small team wants a web page that lists remote MCP servers by reading their Server Cards, the public metadata documents chartered by SEP-2127 (created 2026-01-21, Final). Three planning questions come up.

**Where does the project sit in the rollout?** The migration path starts with an optional Phase 1, in which servers expose cards without needing client support. Phase 2 is recommended and has clients fetch cards for enhanced discovery and pre-connection validation. Phase 3 is marked as future and covers ecosystem tooling for registries, security scanning and automated discovery. The directory resembles Phase 3 tooling, and it can show cards only for servers that have taken up Phase 1.

**Can the page fetch cards from other origins?** Browsers use CORS headers to decide whether one origin may read another's response. A card's host may send this header:

```
Access-Control-Allow-Origin: *
```

Wide-open CORS is acceptable for cards because their content is limited to public, read-only metadata.

**How does the team check a fetched card?** The wire format is maintained in `modelcontextprotocol/experimental-ext-server-card`, where the extension is incubated and which graduates to `ext-server-card` on acceptance. The team finds four things there:

- the TypeScript schema, which is the single source of truth
- the JSON Schema generated from it
- valid and invalid example documents
- discovery documentation with the full threat model and the normative CORS, caching and transport requirements

The team plans to validate incoming cards with the JSON Schema, test its validator on both sets of examples, and take its caching behavior from the normative requirements.